**Laying out a context dashboard**

Sofia is designing a monitoring screen for a support agent that delegates work to subagents. She wants a headline figure on top, a breakdown in the middle and itemized lists below.

The `SDKContextUsage` type in the TypeScript Agent SDK (exported from v0.3.232) is the structured `/context` report, and its fields fall into those groups:

- **Whole session:** `model`, `total_tokens`, `raw_max_tokens`, `percentage` and the optional `over_limit`.
- **Breakdown:** `categories`, with one `SDKContextUsageCategory` per row of the usage-by-category breakdown.
- **Individual items:** `mcp_tools`, `memory_files`, `agents` and the optional `skills`, each attributing tokens to specific items.

One labeling detail matters for Sofia's header. The `model` field names the main loop's model that Claude Code computed the usage for, not a subagent's model. Her code also needs to handle `over_limit` and `skills` being absent.